A freelance web developer, Kwame, has just launched a site for a dental clinic. The client's first question is whether anyone is booking appointments through it, and the second is whether Google has found the new pages. Nothing is being measured yet.

Kwame's job is groundwork, and the Analytics & Search Console Skills plugin from Automations.app, listed in the Claude plugin marketplace, includes it. The plugin works with Google Analytics 4 (GA4) and Google Search Console, and its listing names six things it helps set up: tracking, GTM, consent, key events, sitemaps and indexing. For the clinic, tracking and key events bear on the question about bookings, while sitemaps and indexing bear on the question about Google finding the pages. These setup tasks are part of the plugin's 20 practical skills.